All tests pass for a pub-quiz app's streaming hints, yet real hints come out garbled. The tests replay a recording of a Claude stream captured under API version `2023-01-01`, while production sends a later `anthropic-version` header.

The recording predates a format change. Claude API version `2023-06-01` reworked streaming server-sent events (SSE) in three ways:

- Completions became incremental: `" Hello"`, `" my"`, `" name"` instead of the cumulative `" Hello"`, `" Hello my"`, `" Hello my name"`.
- All events became named events instead of data-only events.
- The unnecessary `data: [DONE]` event was removed.

A parser tuned to the old recording overwrites the text with each piece, expects unnamed events and waits for `data: [DONE]`. The developer should record a fresh stream under the production version, append each piece to the text so far, handle events by name and drop the wait.